An online tutoring company is retiring its old scheduling tools. A developer writes a cleanup job meant to remove the old package of Claude access for Slack altogether, and then looks for the delete call to finish the job.

The package is a Claude Tag Bundle, a named set of access such as plugins, credentials, and domains. A Bundle can be deleted only in claude.ai, so the Claude Tag API (beta, Claude Enterprise organizations only) can't do that step. Organization owners and Claude Tag admins are the people who handle it, and they can also create Bundles in claude.ai.

The job can still do part of the work, since the API detaches a Bundle from channels and workspaces. For the rest, the developer asks an owner or Claude Tag admin to delete the old Bundle in claude.ai and create its replacement there.